`team-pipeline` and `rep-context` are two skills that Anthropic's knowledge-work-plugins sales plugin describes as being for leaders. With `team-pipeline`, a leader sees a team's pipeline by rep and by stage, including at-risk deals and coaching moments. The `rep-context` skill prepares a leader for a 1:1 with one rep and covers that rep's pipeline, recent activity and where they may need help.